# Decision guide: one large prompt or RAG?

An application that answers questions about documents with Claude has two basic options. The simple one extracts all the text from a document and places it in a single prompt, for example inside `financial_document` tags along with an instruction to answer the user's question. The other is Retrieval Augmented Generation (RAG), which splits documents into smaller pieces, called chunks, and sends Claude only those relevant to each question.

**Does the content fit in one prompt?** Prompts have hard token limits, and very long documents simply won't fit. Scaling beyond what a single prompt holds is one of the cases in which RAG's preprocessing complexity pays off.

**What kind of questions do users ask?** RAG suits large documents or document collections where people ask specific questions that require only portions of the content.

**Do speed and cost matter?** A larger prompt costs more money and takes longer to process. Because RAG produces smaller prompts, it brings faster processing and lower costs. That makes it worthwhile when faster responses are wanted or when costs have to be managed across many queries.

**Is the engineering justified?** RAG means implementing chunking, search and retrieval. That technical overhead has to make sense for the particular application.

Neither option wins everywhere. Sometimes putting everything into one prompt works fine and RAG is unnecessary. In other cases RAG becomes essential for making the system practical and performant.